The prebuilt skills `docx`, `pdf`, `pptx`, and `xlsx` aren't available on a self-hosted Claude Managed Agents server. An agent that names any of the four is refused. To give an agent the skill on your server, take the skill's source from https://github.com/anthropics/skills and upload it as a custom skill.